**At what point should I grab a copy of the EFS setup file for our records? I was going to wait until the connection works.**

That would be too late. When you connect an Amazon S3 bucket for Enterprise Frontier Safeguards (EFS, in beta) customer-owned storage, the Claude Console stops showing the setup file and its commands once **Test setup** passes. Save both beforehand. Open the **Connect storage** dialog, enter your bucket's details, and stop at the **Create in AWS** step, which is where the file and commands appear. Store them, run them in AWS or hand them to whoever will, and click **Test setup** after the resources exist.